**Q: How does Anthropic's Marketing plugin structure upsell emails and teaching-style email series?**

Its `email-sequence` skill has a starting template for each. Upgrade/upsell runs 3-5 emails over 2-3 weeks: a usage milestone or success celebration, a feature gap or limitation the user is hitting, upgrade benefits with proof, a limited-time incentive, and a direct comparison of plans. Educational drip runs 5-8 emails over 4-6 weeks. It opens with an introduction covering what recipients will learn, then gives three lessons on a foundational, an intermediate and an advanced concept. A practical application or exercise follows, then a resource roundup, and the series ends with graduation and next steps. The skill tells Claude to adapt both to the user's goal and audience.